**Q: I have agent teams on in Claude Code, with teammates in split panes. Will they all use Code Mode when I do?**

In split panes they won't. Code Mode is the experimental Claude Code feature in which Claude writes JavaScript that makes its tool calls, and whether teammates use it depends on the display mode of agent teams. Teammates run in Code Mode in the in-process display mode, which is the default, and they start without it in split panes. There is a version condition as well: using Code Mode with agent teams on requires Claude Code v2.1.326 or later, which is higher than the v2.1.323 minimum for Code Mode itself.